**What actually blocks group setup in Claude Enterprise?**

Three prerequisites block it outright:

1. The connection to your identity provider (IdP), such as Okta or Microsoft Entra ID, is configured, and single sign-on is enforced.
2. The provisioning app is set up in the identity provider.
3. Your domain is verified and domain claiming is turned on. Claiming routes everyone signing in with that domain's address into your organization, and it cannot be reversed.

One more item is a must-do even though it isn't a blocker: give at least two members the Owner role before configuring single sign-on, as insurance against locking yourselves out. Your identity team may already have much of this groundwork in place for other systems.